Skills over MCP is the beta, announced by Anthropic on November 24, 2026, in which an MCP server delivers skills alongside its tools. In Claude Code modes other than auto mode (the default) and bypass mode, it requires approval at two points. A server's skill needs approval before it loads for the first time, and it needs approval again when there is a new version.